A QA engineer has tried three times to remove the same Claude Code background job. Each attempt leaves it in place, with a note that another finished session also records the same worktree.

Repeating the deletion won't help. Claude Code keeps a background session when its worktree holds commits that it can't confirm are saved elsewhere. In some cases the refusal offers to discard those commits. When the message says the worktree is also recorded by another finished session, though, deleting again doesn't discard the worktree.

What she can do is push the commits, so that they land on a remote-tracking branch such as `origin/claude/fix-login`, and then try deleting the session once more:

```bash
claude rm <id>
```